Consider an agent in the Claude Managed Agents beta that uses GitHub's MCP server and needs credentials for it. The server itself is described when the agent is created, as `{"type": "url", "name": "github", "url": "https://api.githubcopilot.com/mcp/"}`. An agent can list as many as 20 such servers in `mcp_servers`, provided no two share a name. Credentials for MCP auth, along with environment variables, come from a vault and are supplied when the session is created. The session names its vaults by ID, for example `["vlt_abc123"]`, in the optional array called `vault_ids`.